Will three years of post-mortem write-ups fit in one request? The archive runs to 620,000 words, and an engineer building an outage-pattern finder at a verified organization remembers that a million tokens holds about 750k words.

That figure describes models before Claude Opus 4.7. Claude Mythos 5.1 has a context window of 1M tokens, and on the current tokenizer, introduced with Claude Opus 4.7, 1M tokens is roughly 555k words or 2.5M Unicode characters. A 620,000-word archive is over that estimate, so the engineer should divide it, for example by year, or drop some write-ups.

All of these conversions are approximate, including the rule of thumb that 200k tokens is roughly 150k words. Claude Mythos 5.1 is available only to organizations verified through Anthropic's verification programs.